`api_key` and `aws_profile` are two options on the beta Claude Platform on AWS client, given here by their Python names. The first supplies an API key, and the second selects a named AWS profile. Their equivalents in other SDKs are listed in this table.

| SDK | API key | Named profile |
| --- | --- | --- |
| TypeScript, PHP | `apiKey` | `awsProfile` |
| Go | `APIKey` | `AWSProfile` |
| Java | `.apiKey()` | `.awsProfile()` |
| C# | `AwsClientOptions.ApiKey` | `AwsClientOptions.AwsProfile` |
| Rust | `Auth::ApiKey` | `Auth::Profile` |